Reading a student's thesis chapter, a committee member is surprised at how few cells were thrown out during cleanup of the single-cell RNA-seq data. He asks the student to justify such lenient cutoffs.

The student used the defaults from the scverse QC guidelines in the single-cell-rna-qc skill of Anthropic's bio-research plugin, which intentionally err on the side of keeping cells. The guidelines give four reasons. The first concerns rare populations: stringent filtering may remove rare but viable cell types. The second is biological variation, since some healthy cells naturally have extreme values. The third is reversibility, because it is easier to filter more later than to recover lost cells. The fourth is downstream robustness: modern normalization methods handle moderate quality variation. The student can cite these and add that the guidelines suggest stricter thresholds if downstream analysis shows quality-driven clustering.